Noor, a backend developer at a small logistics company, has used Claude Code for a few weeks and suspects she is getting only part of its value. She wants guidance from the company that makes it, and her shifting on-call schedule makes a fixed-time event hard to attend.

Anthropic's webinar "Claude Code Best Practices: Power User Insights from Lightspeed Portfolio Companies" fits both needs. It is a technical session that presents Anthropic's best practices for getting the most from Claude Code, and it is offered on demand, so Noor can watch it when her schedule allows. The featured speakers are Thariq Shihpar, who works on Claude Code at Anthropic, Adam Mhatre, co-founder and CTO of Photonium, and Matt Moore, founder and CTO of Chainguard. The webinar's page is https://claude.com/resources/webinars/claude-code-best-practices-lightspeed.